**Decision guide: what to clear and what to save in a long-running Claude agent**

The Claude Developer Platform gained two context management features on September 29, 2025, when Claude Sonnet 4.5 was Anthropic's latest model. Context editing clears stale tool calls and results from the context window. The memory tool stores information in files outside it. Anthropic's three use cases show how the work divides between them.

**If the agent writes code:** context editing clears old file reads and test results. Debugging insights and architectural decisions are preserved in memory. The agent can then keep working on a large codebase without losing progress.

**If the agent does research:** key findings go into memory, and context editing removes old search results. Anthropic said this builds knowledge bases that improve performance over time.

**If the agent processes data:** intermediate results are stored in memory while context editing clears the raw data. This lets the agent handle workflows that would otherwise exceed token limits.

**If the work spans more than one session:** the memory tool is the feature that applies. It allows an agent to maintain project state across sessions, build up a knowledge base over time, and reference previous learnings without keeping all of it in context.

**If the question is one feature or both:** Anthropic's own numbers from that date offer a reference point. On an internal evaluation set for agentic search with complex, multi-step tasks, context editing by itself gave a 29% improvement. Adding the memory tool to context editing improved performance by 39% over baseline.